On a whiteboard, Dmitri has listed everything he wants Claude to do with his school district's library system: look up titles, place holds, read borrower records, and run a standard "build a reading list" routine. The list mixes actions, data, and repeatable tasks, and he needs a way to sort it before coding.

The Model Context Protocol (MCP), the open standard behind Claude's connectors, supplies the categories. An MCP server exposes its capabilities to Claude in three forms:

* **Tools** are actions Claude can perform, such as search, create, and modify.
* **Resources** are data Claude can access, such as files, documents, and records.
* **Prompts** are predefined interactions for specific tasks.

Dmitri files the title lookup and hold placement under tools, borrower records under resources, and the reading-list routine under prompts.